**We want a chart of remote versus local Claude Code usage, maybe split by editor too. Possible from the Analytics API?**

Both splits are there. Each Claude Code Analytics API record has an `is_remote` boolean: `true` means the usage came from remote Claude Code sessions, and `false` means local sessions. The record's `terminal_type` names the terminal or environment Claude Code was used in, with values such as `vscode`, `iTerm.app` and `tmux`. Those three are examples, so let your chart handle other values. In Python, with `records` holding the response's `data` entries:

```python
from collections import Counter

chart = Counter()
for r in records:
    chart[(r["terminal_type"], r["is_remote"])] += r["core_metrics"]["num_sessions"]
```